To tell where a file exported from Claude ended up, and where it came from, read the `claude_file_exported` activity in the Compliance API feed (`GET /v1/compliance/activities`). The originating chat, if the export began in one, is in `claude_chat_id`. The file's ID is in `claude_file_id`, but expect it to be missing for session-only files, which lack a stored file record. The kind of destination is reported as "device", "google_drive", "connector" or "unspecified", and the field holding that value is `export_destination`.